A pub-quiz app adjusts its question-setting agent per venue by changing the agent's configuration when each session starts. The setter shares the rounds among copies of itself and sends the finished set to a separately saved answer-verifying agent. The developer expects the venue's changes everywhere but sees them only in the setter and its copies.

Agent configuration overrides in Claude Managed Agents (beta), given when a session is created, have exactly that reach. They apply to the agent that the session runs and to its copies, which are listed as `{"type": "self"}` in a `predefined_agents` list. Entries referenced by ID are unaffected, so the verifier keeps its own model, system prompt, tools, MCP servers and skills.

To change the verifier, the developer updates its definition and then updates the setter so the list references the newer version. The lists belong to the `multiagent_20261001` type, which Amazon Bedrock doesn't support.